Between 450 and 578 output tokens covered every result at three of the settings when Anthropic ran one prompt three times per setting on Claude Opus 5.5. One setting produced 468–495 output tokens and 14–16 thinking tokens. The next produced 540–569 and 77–97. The third had the widest spread, at 450–578 and 19–116. Counts depend on the prompt and the model, so these are sample figures only. In order, the settings were the Claude API effort levels `low`, `medium` and `high`.